**`EnvironmentWorker` and memory stores**

`EnvironmentWorker`, from the Python, TypeScript, or Go SDK, is a worker that mounts memory stores into a Claude Managed Agents self-hosted sandbox (beta). A worker is the process on your side that claims work items, downloads each store, and syncs changes back. The command-line alternative is the `ant` CLI, version 1.33.0 or later. When your own code launches the worker, that code must forward the work item's secret to it.